Curators at a science museum have asked for a drop-down menu of Slack channels where Claude hasn't been introduced yet, so that they can pick the next exhibit team to try it. The developer's first idea is to fill the menu from Anthropic's side.

List Slack Channels in the Claude Tag API (beta, available to Claude Enterprise organizations only) can't fill that menu alone. A channel appears in the API's lists only after it is set up, that is, once Claude Tag holds a settings record for it, and the same rule applies to workspaces. The channels that the curators want are exactly the ones missing from the response.

Slack holds the complete list of a workspace's channels. The developer fetches that list from Slack, fetches the set-up channels from List Slack Channels, and offers the channels that appear only in Slack's list.